The `org:admin` login through the `ant` CLI yields an organization-level credential, the kind that organization resources require in the Anthropic Terraform provider (`anthropics/anthropic`, beta) on the Claude API:

```bash
ant auth login --profile admin --scope org:admin --base-url https://api.anthropic.com
```

Only an organization admin can complete this login. Organization resources include types such as `anthropic_workspace`, `anthropic_service_account` and `anthropic_federation_rule`.